**Model used by a Claude Code fork**

A fork, the Claude Code subagent that inherits the entire conversation so far, runs on the same model as its parent conversation. The model is one of the things it carries over, along with the system prompt, tools, and message history. A non-fork subagent does not follow that rule: Claude Code determines its model through the subagent model order. The two kinds of subagent can therefore end up on different models within one session.